**Q: NBIM aimed for 20% efficiency gains with Claude. Did it get there, and how fast?**

According to Anthropic's financial services guide to building autonomous AI agents, it did. The guide reports that Norwegian Bank Investment Management (NBIM), manager of Norway's sovereign wealth fund, achieved a 20% efficiency improvement by June. This is the first of several measurable results that the guide says NBIM's AI transformation delivered within its first year. The figure matches the goal NBIM had set when it partnered with Anthropic and AWS to deploy Claude across the organization, which was 20% efficiency gains across all operations.